Owen, a product manager for a customer help widget, must decide whether fewer missed answers are worth a slightly slower reply. His engineers propose reranking, a second pass in which a specialized model rescores retrieved chunks. The Claude Cookbook guide "Enhancing RAG with contextual retrieval" (September 13, 2024) gives expected figures for both sides of that decision.

The guide uses Pass@10, which checks whether the correct chunk is among the first 10 retrieved, on a codebase dataset. Contextual embeddings alone (chunks embedded with added context) scored 92.34%. Adding reranking with Cohere's `rerank-english-v3.0` was expected to reach about 95%, an additional 2-3%. In terms of failures, that is a drop from 7.66% to about 5%.

The cost is query latency. Reranking adds about 100-200ms per query, depending on the size of the candidate set. Owen can weigh that delay against his widget's response-time target.